A marketing agency builds a separate Claude-powered copy tool for each client, all inside one Claude Console organization. For one client's weekly review, the developer downloads everyone's usage and deletes rows in a spreadsheet.

Filters in the Usage and Cost Analytics API (beta) do that narrowing on the request. `workspace_ids` and `api_key_ids` are different filters, so they combine with AND. Adding `group_by=["service_tier"]` returns one row for each tier, each covering the whole range. In Python:

```python
import anthropic

client = anthropic.Anthropic()

rows = client.beta.organization.analytics.usage.list(
    starting_at="2026-09-14T00:00:00Z",
    ending_at="2026-09-21T00:00:00Z",
    workspace_ids=["wrkspc_01JwQvzr7rXLA5AGx3HKfFUJ"],
    api_key_ids=["apikey_01Rj2N8SVvo6BePZj99NhmiT"],
    group_by=["service_tier"],
)

for row in rows:
    print(f"{row.group.service_tier}: {row.usage.total_tokens}")
```

Replace the sample IDs with real ones, found through the List Workspaces and List API Keys endpoints or in the Claude Console. A Console organization authenticates with an Admin API credential, such as a Console Admin API key.